**Getting a PHP array out of a structured output response**

*I'm fairly new to this. I sent a raw JSON schema with the Claude PHP SDK, the call worked, and now I'm holding a `$message` object. Where is my data hiding?*

Your data arrives as JSON text inside a text block in `$message->content`. With structured outputs, that text follows the schema you sent. Reading it takes two steps: locate the block that is an instance of `\Anthropic\Messages\TextBlock`, then decode its `text` property.

```php
$textBlock = array_find($message->content, static fn ($block): bool => $block instanceof \Anthropic\Messages\TextBlock)
    ?? throw new \RuntimeException('Expected a text block in the response.');
$contact = json_decode($textBlock->text, associative: true);
var_dump($contact);
```

The `?? throw` part raises an exception when no text block is found. Setting `associative: true` makes `json_decode()` return a PHP associative array, with keys such as `name` or `email` if your schema defines those fields.